A freelance developer named Tomás has inherited a Mac app that hosts Zoom calls, and he keeps meeting unexplained failure codes. He wonders whether the guidance he found rests on enough of Zoom's documentation to be worth trusting for troubleshooting as well as setup.

The Meeting SDK macOS Guide in the partner-built Zoom plugin for Claude answers this in its validation snapshot, a short record of the material behind the guide. For documentation, it lists coverage of get-started, integrate, start/join/auth paths, default UI, custom UI, service quality and error-code pages. For the API reference, its snapshot includes class/protocol maps, globals/functions pages and file-level references. Tomás can see that error-code pages are among the covered docs, next to the service quality pages, and that the reference side reaches from classes and protocols down to individual files.